**So even Anthropic says a person still needs to check Claude Opus 4.6's financial work?**

Yes. Anthropic's February 5, 2026 article "Advancing finance with Claude Opus 4.6" cautioned that "AI for finance remains an active frontier." It told users to continue reviewing Claude's outputs to ensure they meet their specifications, and it added that "particularly for high-stakes work, human judgment remains essential." The warning appeared in the same article in which Anthropic reported the model's benchmark gains and announced updates to Cowork and Claude in Excel along with the launch of Claude in PowerPoint.